**Async tool still running when a thread compacts**

*Q: My agent runs on a Claude message thread with async tools. If compaction hits while a call is in flight, I'll just start the new thread and post the result there when it finishes. Fine?*

That plan won't work. With async tools, a tool call can still be running at the `compaction` block, the summary that threshold compaction writes when input tokens reach the trigger. A new message thread started from that summary can't accept the later results of such a call.

Threads are append-only, so compacting one means starting a new thread from the summary. Check for running calls before you take that step. The limit applies to thread compaction (beta headers `message-threads-2026-08-12` and `compact-2026-01-12`), available on the Claude API, Claude Platform on AWS, and Claude in Microsoft Foundry.